**Q: I heard the head of revenue at OpusClip gets a weekly list of decisions from Claude. True?**

That matches his own account. Franz-Josef Schrepf, Head of Enterprise Revenue and Partnerships at OpusClip, said: "Claude will feed back the top 10 decisions I need to make this week." He added that "suddenly the dots between sales, product, marketing, and CS connected themselves," where CS means customer success. Schrepf was describing the call intelligence workflow his B2B revenue team built with Claude Code, which distills external call transcripts into summaries and combines them with HubSpot and Linear data in a weekly executive brief. The team had moved from Claude Opus 4.5 to 4.6, whose larger context window let it feed in multiple call transcripts and data exports in a single session.